**Tools listed in the system prompt**

Some Claude API harnesses name their callable tools in the `system` prompt and declare one generic dispatcher tool that routes the calls. In this design, adding or removing a callable tool edits the system prompt. Models with preserved thinking, such as Opus 5.5 and later, require `system` to match the record in each replayed `thinking` block's `signature`, so the edit breaks the conversation's reasoning. The fix keeps the prompt fixed and announces each change in an appended message, for example "You can now call X".